**Q: Getting 4702 from Zoom OAuth, and a teammate saw 4704. Same problem?**

They are treated together. The Zoom plugin for Claude, in its `oauth-errors.md` reference, puts 4702 and 4704 in one row with the messages "Invalid client." / "Invalid client secret." The description says that the client ID does not match the authenticated client, and that either the client ID or client secret isn't entered correctly or the related app doesn't exist.

For both codes, the first step is to verify that the client ID and client secret are entered correctly in the header. If the two values check out and the error remains, the reference says to contact Zoom for further assistance.